An OpenTelemetry destination tells the Claude API which OTLP endpoint receives trace spans and how to authenticate with that endpoint. Spans from a workspace are exported only when an enabled destination covers that workspace. Coverage doesn't take effect instantly: once a destination begins to cover a workspace, that workspace's spans can need up to a minute to show up. When no Claude API spans appear, confirm the coverage and the enabled state first.